**Spotting a storage failure without waiting for an email**

A small team running a gardening-advice chatbot on Claude has set up an inbox rule for messages from Anthropic. They figure that an email will arrive if their Google Cloud Storage bucket ever stops receiving data.

An inbox rule is the wrong alarm. Their bucket is customer-owned storage in Enterprise Frontier Safeguards (EFS), in beta on Claude Platform, which keeps a workspace's Sealed Safety Data in the customer's own cloud account. Neither an email nor the bucket's status is a reliable warning of failure.

The signal to watch is new objects under `slab/`, at `gs://<bucket_name>/<organization_id>/safeguards-data/slab/`. Noticing quickly matters because failed writes can be lost if the bucket isn't restored within about 46 hours of the request. When the team notices a failure, they should tell their Anthropic account team as soon as they can.